**Q: I'm writing a validator for my MCP server's discovery output. Which fields are mandatory, and should I reject keys I don't recognise?**

For Model Context Protocol (MCP) version 2026-07-28, the object returned for `server/discover` is `DiscoverResult`, and five of its fields are required:

- `resultType`, a string
- `supportedVersions`, an array of strings
- `capabilities`, a `ServerCapabilities` object
- `ttlMs`, a number
- `cacheScope`, either `"public"` or `"private"`

Two more are optional: `_meta`, typed `ResultMetaObject`, and `instructions`, a string. Unknown keys are not grounds for rejection, since the interface ends with the index signature `[key: string]: unknown`, which permits extra properties. The caching fields `ttlMs` and `cacheScope` are on the required list, so flag a result that lacks them.